**`/etc/apparmor.d/bwrap` for Claude Code Bash sandboxing**

`/etc/apparmor.d/bwrap` is the AppArmor profile you create on Ubuntu to allow user namespaces for `/usr/bin/bwrap`, the bubblewrap program that Claude Code's Bash sandboxing needs. Write it from a terminal:

```bash
sudo tee /etc/apparmor.d/bwrap > /dev/null <<'EOF'
abi <abi/4.0>,
include <tunables/global>

profile bwrap /usr/bin/bwrap flags=(unconfined) {
  userns,
  include if exists <local/bwrap>
}
EOF
```

Run `sudo systemctl reload apparmor` to load it, then restart Claude Code. Other programs can also use bubblewrap to bypass Ubuntu's user namespace restriction until the profile is removed.